`/cold-start-interview`, the setup skill of the litigation-legal plugin in Anthropic's claude-for-legal repository, has Claude ask in-house counsel about document storage and conflicts clearance as part of its Landscape pillar. On storage, Claude asks where matter documents live (filesystem, Drive, SharePoint, Box, Gmail, CLM, DMS or eDiscovery), what the default matter folder pattern is, and how documents get shared with outside counsel. On conflicts, it asks how the team runs the check, who does it, and whether clearance is a hard block on intake or runs in parallel.